**New to this API. When I list telemetry destinations, what do I actually get for each one?**

Each entry in the `data` array from the Claude API's beta `GET /v1/organizations/telemetry_destinations` endpoint is a BetaTelemetryDestination object. In the sample 200 response, an entry has these fields:

- `id` and `type`, where `type` is `"telemetry_destination"`
- `display_name` and `endpoint_url`
- `header_names`, an array of strings
- `state`, such as `{"type": "enabled"}`
- `traces` and `delivery_health`, both nested objects
- `workspaces`, such as `{"type": "all"}`
- `created_at` and `updated_at`, timestamps like `"2019-12-27T18:11:19.117Z"`

The `workspaces` object is the one that determines whether a destination matches the `workspace_ids[]` filter.